Priya runs platform engineering at a logistics company that reaches Claude through Google Cloud, in the Anthropic-managed setup. A new forecasting team needs its own space, and she wants to create it from a script. She needs the exact address to send the request to.

The Claude API operation for this is Create Workspace, `POST /v1/organizations/workspaces`, listed in the beta part of the API reference. It adds a named Workspace to an organization. On Google Cloud (Anthropic managed), the full URL is:

```
https://claude.googleapis.com/v1/projects/$ANTHROPIC_GOOGLE_CLOUD_PROJECT/locations/global/claudeOrganization/invoke/v1/organizations/workspaces
```

Priya sets `ANTHROPIC_GOOGLE_CLOUD_PROJECT` to her Google Cloud project and sends a POST to that address. The JSON body includes a `name` of 1 to 255 characters, such as `"Forecasting"`.